**Q: We've always given Haiku a fixed thinking allowance with `budget_tokens`. After swapping Claude Haiku 4.5 for Claude Haiku 5.5, those calls error out. Is our budget value wrong?**

The value isn't the problem; the mechanism is. Setting `budget_tokens` is manual extended thinking, and Claude Haiku 5.5 returns an error for it. This is a breaking change from Claude Haiku 4.5. Remove `budget_tokens` from your Claude API requests and use adaptive thinking in its place. With adaptive thinking, Claude Haiku 5.5 decides for itself when to think and how much, and it is already on by default. To influence the balance of quality versus speed and cost, you can optionally set the `effort` parameter.